The cma skill in the Turbooffice plugin for Claude runs a CMA in TurboOffice, the service where the user's real estate deals are kept. A CMA means pricing a home from the sales around it. A request for the skill can name the task directly, as in "run a CMA on 117 Terrace Dr", or it can ask what a particular house should be listed at.